Before next quarter's planning meeting, Amara, who runs a software consultancy, has to decide whether having several AI workers tackle coding jobs at the same time is worth discussing as a business move. Her interest is less in the code than in what adoption means for the company.

Part of an on-demand webinar from Augment Code and Anthropic is aimed at that angle. "Scaling development with remote agents: Best practices and deep dive with Augment Code" lists a topic that it calls "Economic unlock strategies." Under that label it covers two things. The first is parallel agent execution, which means running multiple agents at once. The second is the business impact of adopting remote agents, the webinar's term for AI agents that run in the cloud. The phrase "economic unlock" is the webinar's own label for the topic.